Background compaction (beta, Claude Platform) should be started while the context window still has room to spare. The conversation keeps growing on its full history until the swap, the moment when the summary block replaces the summarized messages. Turns that arrive while the compaction request runs are added on top of the unshortened history, so the window needs space for them at the time the request is sent.